**Q: Does LlamaParse put any numbers on how much cheaper or more accurate it makes document reading?**

It gives two figures in its Claude marketplace listing: reading documents at 4x lower token costs, and up to 5x higher accuracy. The accuracy number carries the qualifier "up to," so it is a ceiling and not a promise for every document.

The listing frames these gains as helping you "achieve the Pareto frontier in cost and accuracy." A Pareto frontier is the set of options where neither measure can be improved without giving up some of the other. Both figures and the frontier framing are claims made in the LlamaParse listing itself.